Ines monitors social media for an airline. Her Claude prompt labels tweets "Positive" or "Negative", and she dreads stormy nights, when stranded passengers write things like "Excellent!" and mean the opposite. Her draft holds a single line telling Claude to watch out for that.

A pattern for teaching Claude a corner case, meaning an unusual input that is easy to get wrong, pairs such a warning with an example of it. The warning names the trap, and the tagged input/output pair shows the right answer:

```
Be especially careful with tweets that contain sarcasm.
For example:
<sample_input>
Oh yeah, I really needed a flight delay tonight! Excellent!
</sample_input>
<ideal_output>
Negative
</ideal_output>
```

This gives Claude a clear pattern for recognizing sarcastic content that might otherwise be misclassified.